An organization's own access controls should stay in place even when Claude has been set to skip content with particular Microsoft Purview labels. Anthropic gives this warning because some files and some surfaces fall outside the filter's coverage. The filter also relies on whatever labels Microsoft reports, and Anthropic calls it best-effort. The setting under this caution is Claude's sensitivity label blocking, which covers files and email.